**Wrapping a converted Zoom frame in a QImage**

To show a Zoom Video SDK frame in a Qt application on Linux, the YUV420 data first has to become an RGB image. In the Zoom plugin's guide `raw-data-vs-canvas.md`, each frame gets a new buffer of `width * height * 3` bytes that is filled by the YUV-to-RGB conversion. A `QImage` using `QImage::Format_RGB888` then takes ownership of it, and a lambda passed as the cleanup function frees the memory. The class doing this is `QtVideoWidget`, which derives from both `QWidget` and `IZoomVideoSDKRawDataPipeDelegate`.

```cpp
QImage img(rgbBuffer, width, height, width * 3, QImage::Format_RGB888,
          [](void* ptr) { delete[] (unsigned char*)ptr; }, rgbBuffer);
```